**Q: I want Claude Tag to actually open vendor documentation pages and read them in full, not just go off search results. What controls that?**

In an Anthropic-hosted environment, the deciding factor is the environment's network access setting. The environment is the sandboxed compute configuration that the Slack channel's sessions run in, and any page Claude opens with its built-in fetch tool is governed by that setting. So when the job calls for opening and reading pages rather than answering from what search returns, an admin should give the channel an environment that allows the hosts serving those pages. A domain entry won't substitute: if you see "blocked by the network egress proxy" in an Anthropic-hosted environment, that message comes from the fetch tool, and only an environment that allows the host clears it.